`go install` builds Anthropic's `ant` CLI for Claude Platform from source. It requires Go 1.26.11 or later.

```bash
go install github.com/anthropics/anthropic-cli/v2/cmd/ant@latest
```

The resulting binary is placed in `$(go env GOPATH)/bin`. If that directory isn't already on your `PATH`, add it so the shell can find the `ant` command:

```bash
export PATH="$PATH:$(go env GOPATH)/bin"
```